A Compliance API pagination cursor, the stored value that lets a client continue through paged results, is scoped to the organization and not to the key that obtained it. For that reason, cursors saved before a key rotation remain valid afterward. An integration with the Claude Compliance API that moves from an old Compliance Access Key or Console Admin API key to its replacement can send the cursors it already has along with the new key.